A developer scripting menu translations for a restaurant chain needs the `ant` CLI to target a particular workspace. Out of habit she exports `ANTHROPIC_WORKSPACE_ID`, although the script calls Claude Models on Google Cloud (Anthropic managed), the Claude API run by Anthropic and reached through a Google Cloud project.

That variable and the `--workspace-id` flag should both stay unset here. The CLI still sends their value as an `anthropic-workspace-id` header, and requests to this offering must not carry that header. The workspace ID is part of the URL on this offering.

The workspace is chosen with the `--google-cloud-workspace-id` flag or with the `ANTHROPIC_GOOGLE_CLOUD_WORKSPACE_ID` environment variable. Her script now starts with these lines, where the value is a placeholder for her real ID:

```bash
unset ANTHROPIC_WORKSPACE_ID
export ANTHROPIC_GOOGLE_CLOUD_WORKSPACE_ID=your-workspace-id
```